**Setting up a channel now and configuring it later**

A Slack channel can be set up for Claude Tag without choosing any values, because Set Up Slack Channel accepts a `settings` object but doesn't require one. The later configuration step is stricter: Update Slack Channel, like Update Slack Workspace, must include `settings` (`Settings` in the C# and Go SDKs). That object can name just the settings being changed, and the response still contains all six. The Claude Tag API is in beta and limited to Claude Enterprise organizations.